An administrator who wants Claude Desktop on third-party (3P) to receive updates without using `api.anthropic.com` can point the update feed at `releases.claude.com`. Binaries are unaffected by the change and continue to download from `downloads.claude.ai`, so that host stays on the firewall allowlist. Other features, such as Claude API inference or non-essential telemetry, can still need `api.anthropic.com`. The switch that moves the feed is `updateViaUpdatesHost`, set to `true`.